**I set up the Legal Builder Hub plugin a while ago and want to tweak one setting. Do I have to go through the whole setup interview again?**

No. The Legal Builder Hub plugin, part of Anthropic's claude-for-legal GitHub repository, includes a skill named `customize` for exactly this case. You run it with:

```
/legal-builder-hub:customize
```

It lets you change one thing in your Builder Hub profile, such as a watched registry or an update notification preference, without repeating the cold-start interview (the plugin's first-run setup) and without editing YAML by hand. The command accepts an optional argument, which can be either the name of a profile section or a description, in your own words, of what you want to change.